**Reading one or all plugin marketplaces from Python**

When you already hold a marketplace ID in a Claude Enterprise organization and want its details, a key with `read:plugins` can fetch it through the Plugins API endpoint `GET /v1/organizations/plugin_marketplaces/{marketplace_id}`, exposed in the Python SDK as `retrieve`:

```python
client = anthropic.Anthropic()

marketplace = client.organization.plugin_marketplaces.retrieve(
    "marketplace_01Lp8uM5qS1yG6tV3aW4kQ7r"
)
print(f"name: {marketplace.name}")
```

To walk through all organization-owned marketplaces without writing paging logic, iterate over the result of `list`, which pulls additional pages as the loop needs them:

```python
for marketplace in client.organization.plugin_marketplaces.list(owner_type="organization"):
    print(marketplace.id)
```